**In the EFS template, list permissions point at the bare bucket ARN. Doesn't that expose every key name in our bucket?**

No. The resource is the bucket, but an `s3:prefix` condition narrows each object-listing grant. Here is the condition for media-erasure:

```yaml
Condition:
  StringLike:
    s3:prefix: ["media/*", "safeguards-data/media/*"]
```

In an Enterprise Frontier Safeguards (EFS) customer-held Amazon S3 bucket, each prefix below also applies under `safeguards-data/`:

- read: `s3:ListBucket` and `s3:ListBucketVersions` for `slab/*`, `media/*` and `slab-manifest/*`
- maintenance: `s3:ListBucket` only, for those three plus `inventory/*`
- media-erasure: `s3:ListBucketVersions` for `media/*`
- verify: `s3:ListBucketVersions` for `verify/*`

Verify also holds `s3:ListBucket` for `inventory/*` through `ListInventoryReports`, which Anthropic did not use when the template was written.